**Thinking toggles and top-level effort changes**

Toggling thinking on or off from one Claude API request to the next invalidates the messages cache, and this holds for every model. A change to the top-level `output_config.effort` is treated just like a change to thinking parameters. On models that render the thinking configuration ahead of tools and system, those two caches are invalidated as well. Pinning thinking and effort per route, rather than varying them per request, avoids the loss.